**Q: Which credentials stop me from pinning a workspace in the Anthropic Terraform provider, and are there any catches with them?**

Two kinds are organization-level: an Admin API key, and a federation or login token whose only OAuth scope is `org:admin`. A provider block that uses either can't set `workspace_id`.

The catch concerns federation. A login with only `org:admin` has no tie to a workspace. A federation token with only that scope does have one, even though you can't pin it. It gets the workspace from its federation rule, or from the profile file's `workspace_id` when the rule covers all or several workspaces. To manage organization webhooks with that token, the workspace must be your organization's default workspace.